**An alert that fires on harmless entries**

A solo developer of a hiking-route planner set an alarm for any error involving his AWS KMS key. Since that key started protecting his Claude Platform workspace, the alarm has gone off several times, although the app behaves normally.

He is using customer-managed encryption keys (CMEK), under which Anthropic calls AWS KMS to wrap or unwrap the data keys that encrypt stored data. AWS CloudTrail, the audit log on AWS, can record every operation Anthropic performs with the key, and some CloudTrail entries are expected errors. An error entry is therefore not proof on its own that the setup is broken. Only some errors are expected, so before muting anything he should compare each entry with the expected errors Anthropic documents for CMEK and keep the alarm for the rest.